**Q: I assumed the dashboard data in the Claude Agent SDK email agent demo is just React state, so it's gone once my session ends. Is that right?**

No, the design says otherwise. In the UI State and Components Specification for the email agent in anthropics/claude-agent-sdk-demos, UI state is persistent: it is stored in the database and survives across sessions. React components only handle presentation, rendering data that lives in the database.

Each state instance has a unique state ID, for example `financial_dashboard` or `task_board:session123`, and the stored data is accessed via HTTP endpoints. IDs can include scope suffixes such as `:global` or `:session:{id}` if needed, and actions or listeners determine that at runtime.